The cancel endpoint of Claude's Message Batches API stops a Message Batch, a group of Messages requests handled asynchronously, while that batch is still processing. The Python SDK exposes it as `client.messages.batches.cancel`, which takes the batch ID and returns the batch object.

```python
import anthropic

client = anthropic.Anthropic()

MESSAGE_BATCH_ID = "msgbatch_01HkcTjaV5uDC8jWR4ZsDV8d"

message_batch = client.messages.batches.cancel(MESSAGE_BATCH_ID)
print(message_batch)
```

The ID comes from the response that created the batch or from listing batches. Right after the call, the returned object reports a `processing_status` of `canceling`.